The Postman connector for Claude includes tools for both Postman requests and Postman responses, four for each. For requests, its Claude marketplace listing names `createRequest`, `updateRequest`, `deleteRequest` and `getRequest`. For responses, it names `createResponse`, `updateResponse`, `deleteResponse` and `getResponse`. The two groups follow the same naming pattern of create, update, delete and get.